**Q: Someone paused scheduled scanning on one of our Claude Code Security projects. I searched the compliance feed for a "paused" event type and found nothing. Is pausing just not logged?**

It is logged, under a broader name. In the feed returned by the Compliance API's `GET /v1/compliance/activities`, look for `claude_code_security_scan_project_updated`. That one type is written when a user pauses a project's scheduled scanning, unpauses it, lifts a billing pause on the project, or changes the project's settings. It also covers lifecycle events of the scan project itself: creation, archiving, unarchiving, and migration to a new product experience. Because so many actions share the type, filtering on it with `activity_types[]` can return records for actions other than the pause you are looking for.